Does a file count as certainly deleted once its lifetime in the Claude Files API ends? A design should not assume so, because expiry isn't a guaranteed-deletion control. What is stated about an expired file is that a message referencing it fails. The Java setting behind this is `expiresInSeconds`, passed when building `FileUploadParams` in the Anthropic Java SDK, for example `.expiresInSeconds(86400L)`. Before a data-handling process leans on that setting, consult File expiration in Anthropic's Files documentation.